**Worked example: a price request above the cap**

The merchant agent in Anthropic's `anthropics/commerce-agents` repository helps a business's staff run the back office, staging each write until a person approves it. Its pricing-promotions skill sets out how Claude should handle an ask that exceeds a limit. The numbers below are made up for illustration.

An operator asks for a permanent 15% increase on one listing. Claude's first step under the skill is to read `get_pricing_context` for that listing, which returns the current price, cost, `margin_pct`, the allowed range, `demand_signal` and two caps. One cap, `max_price_delta_pct`, limits a permanent move. The other, `max_promotion_discount_pct`, limits how deep a promotion may go. The skill wants the caps stated before any figure is given.

Suppose `max_price_delta_pct` comes back as 10. The request is past it, so Claude names that cap and proposes a figure inside it, either in the text or as a chip. Claude also offers an alternative for the operator to choose: a date-bound promotion, which the skill treats as the alternative to an over-cap permanent move because promotions end.

Nothing is staged at this point. The skill rules out staging 15% to see whether it passes, and it equally rules out staging the capped figure in its place unasked, on the grounds that either one takes the choice away from the operator. The promotion is likewise not staged unasked as a substitute. Once the operator picks the in-cap figure, Claude stages it.

The movement caps are one of three guardrails the skill names. The other two are the per-change item cap and protected fields, such as a regulated fee.